`Anthropic` is the root namespace of the official Anthropic C# SDK for the Claude API. It contains `AnthropicClient`, the SDK's client class, together with the top-level options. Request and response types are organized elsewhere, in namespaces such as `Anthropic.Models.Messages`, so the root import covers the client and those options:

```csharp
using Anthropic; // AnthropicClient, top-level options
```